**Company got acquired; our Claude Agent SDK sessions will be under a new organization. Do we wipe thinking blocks first?**

Leave them in. For preserved thinking, moving a conversation to another account or another cloud platform is treated like a model switch, so you continue to send the full history, thinking blocks included. Blocks from Claude Fable 5.2, Mythos 5.2, Opus 5.6, Sonnet 5.6, Sonnet 5.5 and Haiku 5.5 are dropped, unbilled and without failing the request, if the new account isn't linked to the producing one. Your setup has an extra risk, though: in the Claude Agent SDK, and in Claude Code too, a conversation from another organization can get a 403 error.